When exploit windows shorten, two questions about detection carry the most weight in Anthropic's Zero Trust guide for AI agents: how long an anomaly goes on before a person knows about it, and what share of alerts someone actually investigates. They are also, in the guide's view, the measurements where AI-assisted automation has the most leverage, so it recommends instrumenting them ahead of any other detection investment. The first measurement is called dwell time and the second is called coverage.